**Denying unlisted hosts instead of prompting (TypeScript Agent SDK)**

A sandboxed command that reaches for a host missing from the network allowlist can be refused outright, with no prompt, on Claude Code v2.1.219 or later. The refusal covers sandboxed commands only, so WebFetch and other in-process tools are not affected. Placement matters: project settings have no effect here, and the value has to come from user, managed or CLI `--settings` settings. In the TypeScript Agent SDK's `SandboxNetworkConfig`, the boolean that selects this behavior is off (`false`) by default and is called `strictAllowlist`.